When many teams contribute to one commerce agent, each piece needs a clear owner. The common parts of the shared prompt go to one platform-level owner and its domain-specific section to a domain owner, while each tool and skill is assigned to exactly one team: order and returns tools and the customer-care skill to care, for instance, and promotion tools and the pricing skill to pricing. Anthropic's September 2026 "A guide to the anatomy of effective commerce agents" sums this up as ownership following the systems.